The registry policy that enables Linux-side sessions went out to forty Windows machines on Monday. Thirty-nine work. On the last one, an analyst named Tomás still can't open a WSL session in Claude Desktop, and the support engineer is guessing at causes.

Claude Desktop writes the reason for a refusal to its log. On the affected device, the engineer opens **Help > Troubleshooting > Show Logs in File Explorer**. This puts a copy of the app's log folder in Downloads. In that copy, she opens `main.log` and searches for this text:

```text
[wslPolicyGate] denying WSL session
```

The cause of the denial comes right after it in parentheses, for example `(cli-file-present)`. She can also recheck the policy itself: `disableWslSessions` has to be `false` or `0` under `HKLM\SOFTWARE\Policies\Claude`, not HKCU, and Claude Desktop must be v1.19367.0 or later.